When a team captures decisions from threads and email chains often, it needs the format of its decision log to stay attached to the folder where the log lives. Claude Cowork handles this through projects. A team that records decisions on a regular basis should take its Decisions folder, the one Claude writes log entries into, and create a project from it.